A procurement analyst at a logistics company has been asked which outside vendors already build their products on Claude, and she wants one place to start looking. Anthropic's claude.com site has a page for this, "Powered by Claude," at claude.com/partners/powered-by-claude. It describes itself as "A curated list of businesses that use Claude to build better, faster, and safer." Each listing gives a short description of a company or product and carries one or more category tags, such as Coding tools, Creative content, Cybersecurity, Business intelligence, Data and analytics, and Communications. The tags let her sort vendors by need. Cursor, for example, is tagged Coding tools, while Elastic is tagged both Cybersecurity and Data and analytics. The page also has a Filter control.